**My mod's command opens a pane fine when I use Claude Code interactively. Under `claude -p` nothing appears, and the result's `reason` begins with `no-surface`. I assumed the pane would just be printed as output?**

It won't be. When `$.ui.open` returns `isPlaced` as `false` with a `reason` starting `no-surface`, nothing is attached for Claude Code to draw on. That's the case in a `claude -p` run and in an Agent SDK run. If the call comes from a `command.run` hook, deliver the content as text by returning an object with a `text` field in place of the pane:

```js
return { text }
```